**Q: Am I right that ib-check-deck's terminology list turns "expensive" into "premium valuation"? And what about "cheap"?**

That is correct. In Anthropic's GitHub repository anthropics/financial-services, the ib-check-deck skill of the pitch-agent plugin includes an IB Terminology Reference, which maps casual wording to the standard for investment banking (IB) materials. It gives "premium valuation" as the only replacement for "expensive". The opposite case has two options: "cheap valuation" becomes either "attractive valuation" or "valuation discount". A line calling a company expensive would therefore describe a premium valuation, while one about a cheap valuation would describe an attractive valuation or a valuation discount.